# Worked example: recovering a Claude Code skill and sharing it with a team

Priya keeps a personal Claude Code skill called `changelog`, a folder with a `SKILL.md` file in `~/.claude/skills/`. One day the folder is gone. She had been running a Claude Code version older than v2.1.280, and a `manifest.json` in `~/.claude/skills/` listed the `changelog` folder.

**Step 1: find it.** When personal skill folders vanish, `~/.claude/skills/.trash/` is the place to look. Priya finds `changelog` inside a timestamped folder there. Before v2.1.280, Claude Code moved the folders named in such a `manifest.json` to that location, after which they no longer loaded.

**Step 2: restore it.** She acts right away, because the folder must be moved before Claude Code deletes it. `TIMESTAMPED_FOLDER` stands for the folder name she found:

```bash
mv ~/.claude/skills/.trash/TIMESTAMPED_FOLDER/changelog ~/.claude/skills/
```

**Step 3: tidy the description.** The skill's `description` field contains `<branch>`, which Claude Code displays as `&lt;branch&gt;`. She has two ways to fix this: rewrite it with square brackets, or move it to the `argument-hint` frontmatter field. She writes `[branch]`.

**Step 4: share it.** Her team wants the skill too, so she copies it into the repository and commits it as a project skill:

```bash
mkdir -p .claude/skills
cp -r ~/.claude/skills/changelog .claude/skills/
git add .claude/skills/changelog
git commit -m "Add changelog skill"
```

The committed skill reaches teammates through version control. It also loads in any Claude Tag channel where this repository is used, as committed project skills do.